**Code Review: A Tool Handler That Trusts Its Input**

This review covers a Python function that runs a weather lookup when Claude, through tool use in the Claude API, asks for one. The argument `tool_input` holds the values Claude produced, and `lookup` is the application's own helper.

```python
def run_weather_tool(tool_input):
    try:
        return lookup(tool_input["location"], tool_input["unit"])
    except Exception:
        return "error"
```

**Comment 1: nothing is checked before the lookup runs.** Tool inputs should always be validated ahead of execution. Here a missing `location` or an unsupported `unit` is discovered only after something breaks.

**Comment 2: the failure message is useless to Claude.** The single word "error" gives no hint of the cause. An informative message lets Claude adapt, for instance by correcting a value and calling again.

A revision addresses both points:

```python
def run_weather_tool(tool_input):
    location = tool_input.get("location")
    unit = tool_input.get("unit", "celsius")
    if not isinstance(location, str) or not location.strip():
        return "location is required: give a city and state, e.g. San Francisco, CA"
    if unit not in ("celsius", "fahrenheit"):
        return f"unit {unit!r} is not supported: use celsius or fahrenheit"
    try:
        return lookup(location, unit)
    except Exception as exc:
        return f"weather lookup failed for {location}: {exc}"
```

**Comment 3: the change ships without tests of Claude's behavior.** Checking the function alone does not show how Claude uses it. Tool interactions need testing across varied scenarios, to verify that Claude uses the tool correctly. Useful cases here include a request with a clear city, a request that names no place, and a lookup that fails, where the reviewer can see what Claude does with the returned message.